**Do I have to drop to raw JSON Schema to get `anyOf`?**

*Our Ruby service defines Claude's structured outputs with model classes. One field needs `anyOf`, and a colleague says the class style can't produce that.*

Your colleague is mistaken, and the field can stay in the class. The Claude Ruby SDK has a union type, `Anthropic::UnionOf[T1, T2]`, which maps to `anyOf` in the schema. `anyOf` is the JSON Schema keyword for a value that may match any of several alternatives. Put the union where the field's type normally goes:

```ruby
class Cell < Anthropic::BaseModel
  required :label, String
  required :content, Anthropic::UnionOf[Float, String]
end
```

In this spreadsheet example, `content` becomes an `anyOf` of the two listed types, so it can hold a number or text. The brackets list types, unlike `Anthropic::EnumOf[:a, :b]`, which lists permitted values.